**Narrowing a variant's interval without starting a new round**

*One variant in my Claude app's eval hill-climb has a wide score interval. Do I need to create another `vN/` round directory and rerun it there?*

No new directory is needed. Run more reps (repeated runs of the cases) and append the rows to that variant's existing `results.jsonl`. Do the same for the baseline's `results.jsonl`, so the comparison stays fair. Then rebuild the report, which recomputes from whatever rows are present. Wait until the runner has exited before rebuilding, because a build during appending would show scores from only the cases that have landed so far.